A team runs a warehouse-inventory assistant on Claude Managed Agents, using both sessions and the dreams feature. An Organization Admin mentions that she intends to stop Anthropic staff from reviewing safety findings in that workspace, and the developer assumes work already underway will carry on untouched.

The change she means is turning off Anthropic Human Review, the review by a small Anthropic team of what automated safety monitoring finds. It affects Claude Managed Agents in two ways. Dreams stop without exception: they don't run in any workspace with Anthropic Human Review off. Sessions can stop too, and that covers existing sessions as well as new ones, depending on how the workspace is set up.

Since the assistant depends on dreams, the developer asks the admin to hold off. Keeping the agent in a workspace with Anthropic Human Review on avoids both limits.